**What changes about budget enforcement once I add async tools to my agent?**

A second checkpoint appears. Claude Managed Agents (beta) checks a session's budget before each model request, and in a session with async tools it also checks before each tool call. New calls don't run once the cap is reached.

Work that is already open, including a call you allow at the cap, can keep adding to list cost (spend at public list rates) until it ends. The status sequence can differ as well. An idle event with `requires_action` can arrive before `budget_reached`. After you send a confirmation or tool result, the session can go `running` again with no model request, then go idle with `budget_reached`.